**How do I hear about it when Anthropic's operating locations change?**

We use Claude Enterprise, and I keep rechecking Anthropic's pages by hand to see where things run. Is there something I can follow?

**Answer:** Subscribe to Anthropic's Trust Center News Feed. It delivers proactive updates about where Anthropic or its Subprocessors operate, which saves you the manual checking. For commercial products such as Claude Enterprise and the Anthropic API, Anthropic uses multiple cloud service providers to process customer data, and these providers are documented in its Subprocessor list. That list tells you who the providers are, while the Trust Center News Feed is where the location updates arrive.